To keep images small, the team behind a recipe-scaling app moved its agent's tool-running container to a stripped-down base. Bash is installed under a nonstandard directory that is on `PATH`, yet the worker does not use it.

The SDK helpers for self-hosted Managed Agents (beta) workers, such as `EnvironmentWorker`, require `/bin/bash` at that exact path. They do not consult `PATH` for it, so the image must provide bash at that location whichever SDK language is used.

The remaining dependencies vary by language. The TypeScript SDK also needs `unzip` and `tar` on `PATH`, plus Node.js 22+. Python and Go extract archives with their standard libraries, so those two utilities are not required there. If the recipe team's worker is TypeScript, its image needs `/bin/bash`, `unzip`, `tar` and Node.js 22 or later.